To run the same prompt over a list of independent inputs at once, Python code can submit one LLM call per input to a thread pool and then collect the results:

```python
with ThreadPoolExecutor(max_workers=n_workers) as executor:
    futures = [executor.submit(llm_call, f"{prompt}\nInput: {x}") for x in inputs]
    return [f.result() for f in futures]
```

`ThreadPoolExecutor` comes from `concurrent.futures`, and `llm_call` is a helper from `util` that sends the prompt. Three workers are used unless the caller passes a different `n_workers`. Anthropic's December 2024 Claude Cookbook notebook "Basic workflows" wraps these lines in its non-production sample `parallel(prompt: str, inputs: list[str], n_workers: int = 3) -> list[str]`.